**The financial statement numbers I'm getting out of `edgartools` look enormous. My guess is they're plain dollars rather than millions. Is that so, and how should an agent report them?**

Your guess is right: statement values are typically raw USD. The `edgartools-sec-data` skill in Anthropic's Research Desk workshop gives three reporting rules for an agent working with SEC filings. First, convert values to millions with `value / 1e6` and label them. Second, always state which filing a number came from, meaning the form, the fiscal period and the filing date. Third, when a figure is missing or ambiguous in the XBRL data, say so rather than estimating it.